Dorota runs a small team that builds a grocery cart widget for Claude as an MCP App. Claude mounts a fresh iframe each time it calls her tool, and she needs each copy to tell itself apart from the others so that only the newest stays active. She had considered inventing an identifier from the mount time.

The supersession pattern for MCP Apps takes two values from the host instead. The election key, a `createdAt` and `seq` pair minted by her server, arrives in the `toolresult` event. The instance ID comes from `hostContext.toolInfo`. With the TypeScript SDK `@modelcontextprotocol/ext-apps`, she reads the ID once the connection is open:

```ts
await app.connect();
const hostContext = app.getHostContext();
const instanceId = hostContext?.toolInfo?.id ?? crypto.randomUUID();
```

When the host supplies no `toolInfo.id`, the expression falls back to a random UUID, so every copy still has an identifier.